**Q: Which processes make good first targets for AI agents at a financial institution?**

Anthropic recommends high-impact, low-risk targets in its October 30, 2025 article "Building AI agents for financial services": areas where the stakes are manageable but the potential impact is meaningful. Two kinds of process fit. One is a process where human oversight already exists. The other is a process where the consequences of imperfect automation remain minimal.

The article names three natural entry points: customer service triage, internal knowledge retrieval, and routine data validation. In these areas, it says, AI agents can immediately reduce workloads while humans remain in the verification loop, and early adoption does not introduce excessive organizational risk.